Every time a freelance web developer asks Claude for a new site, he needs the same starter HTML and React files, a house font and a few icons. He would like Claude to reuse them without spending its limited working context on reading them.

Anthropic's financial-services repository on GitHub includes a skill-creator skill, a guide to building skills (packages that extend Claude's capabilities). It points such files to a skill's `assets/` directory. Listed uses are templates, images, icons, boilerplate code, fonts, and sample documents that get copied or modified. Its illustrative examples are:

- `assets/logo.png` for brand assets
- `assets/slides.pptx` for PowerPoint templates
- `assets/frontend-template/` for HTML/React boilerplate
- `assets/font.ttf` for typography

According to the guide, this has two benefits: output resources stay separate from documentation, and Claude can use the files without loading them into context. The developer's starter project fits `assets/frontend-template/`, and his font fits `assets/font.ttf`.